**I've just connected the Zoom MCP server through the Zoom plugin for Claude, and honestly I can't tell whether it worked. What should I be seeing?**

Look at the list of tools your client has discovered. The Zoom plugin's zoom-mcp runbook treats tool discovery as working when the client can see four tools: `recordings_list`, `search_meetings`, `get_meeting_assets` and `get_recording_resource`.

One further check applies only if your client exposes raw protocol inspection: in that case, verify that `tools/list` succeeds. The runbook also suggests comparing the tools you can see with the zoom-mcp skill's `references/tools.md` file.